**Q: In `anthropic_beta_agent`, `tools.mcp_toolset.default_config` covers every tool from the MCP server, not one named tool, correct?**

Correct. Anthropic's Terraform provider (`anthropics/anthropic`) describes this attribute as the "Resolved default configuration for all tools from an MCP server." It belongs to an MCP toolset entry in the `tools` list of the Claude Managed Agents agent that the data source reads, and it is a single nested object with two read-only attributes. One is `enabled`, a Boolean. The other is `permission_policy`, the permission policy for tool execution. It has no `name` attribute; that field belongs to the items of the sibling list, `tools.mcp_toolset.configs`.